# Runbook in two phases: a Kubernetes rollback to 0.17.x with two environments

This runbook covers a Kubernetes deployment of self-hosted Claude Managed Agents redeployed to 0.17.x. Each environment has its own Helm release name, namespace, and sandbox values file. The `cma-test` names are examples.

## Phase 1: the day of the redeploy

1. Restart any port-forward and any workers that you stopped.
2. Start a session and ask the agent to run a command.
3. If the command runs, start your clients. If it doesn't, or an earlier step failed, troubleshoot the deployment.
4. Leave `dispatcher.retentionDays` at `0`. This value controls idle cleanup, which deletes a session's `/workspace` files after a set idle time. It stays disabled for as long as you run 0.17.x or earlier.

## Phase 2: after the next upgrade

Begin only when you no longer run 0.17.x or earlier. If you restored a backup, your usual idle limit must also have passed since the restore.

1. Copy the session files that you want to keep. Any session past the limit can lose its `/workspace` files within minutes of the change.
2. Open the sandbox values files of the release that is running now, and set `dispatcher.retentionDays` to the values that you wrote down before the rollback.
3. From that release's archive, run the sandbox chart's `helm upgrade` once per environment:

```bash
helm upgrade cma kubernetes/chart --namespace cma -f cma-values.yaml --wait
helm upgrade cma-test kubernetes/chart --namespace cma-test -f cma-test-values.yaml --wait
```

Editing a values file isn't enough, because the `helm upgrade` for each environment is what applies it. On Docker Compose, the equivalent edit is `CMA_SANDBOX_WORKSPACE_KEEP` in the running release's `.env`.